Starting a new conversation, or cutting down a prompt and the files attached to it, is the fix when Claude cannot fit a request into the space it has available. That space is the context window, and a prompt that exceeds it triggers an error. Students on a university-sponsored Claude for Education account see this as an error message about the length limit.